# How to turn off Claude Code's mounted drive prompt

On macOS, Linux, and WSL, Claude Code asks for approval when a recursive `rm` targets a listed mounted drive path such as `/mnt/c` or `/Volumes/USB/build`, even when you have an allow rule for `rm`. The reason shown is `Dangerous rm operation on mounted drive path: <path>`. If you routinely delete build output on an external drive, you can switch this prompt off.

1. In your shell, set `CLAUDE_CODE_DISABLE_MOUNTED_DRIVE_RM_PROMPT` to `1`.
2. Launch Claude Code from that same shell.

```bash
export CLAUDE_CODE_DISABLE_MOUNTED_DRIVE_RM_PROMPT=1
claude
```

The prompt is now gone in that session for every listed mounted drive path, and this includes a whole drive such as `/Volumes/USB`. Suppose you allow `Bash(rm *)`, run in Manual mode (config value `default`), and work in `/Volumes/USB`. When Claude runs `rm -rf build`, nothing asks you first.

The variable removes one check only. With Manual mode and an allow rule for `rm`, other prompts can still appear, without the mounted drive reason:

- **The target lies outside your working directories.** From `/Volumes/USB/project`, the command `rm -rf /Volumes/USB/other` prompts. Adding a directory that contains the target to the session ends that prompt.
- **The target includes a `*`.** `rm -rf build/*` prompts. Either approve it or ask Claude to list each target by name with no `*`.

Critical paths, such as the working directory itself, also keep prompting.